**A parser that chokes on what it does not recognize**

A code review at a restaurant-reservation startup turns up two habits in its home-grown checker: it reads exactly one signature line, and it decodes every listed key before asking what type the key is.

Both need fixing before February 5, 2027. From that date, checkpoints (signed statements of log state) from the beta Access Transparency transparency log, which eligible customers read through the Compliance API, carry both an ECDSA and an ML-DSA-65 signature. A custom verifier must accept more than one signature line. It must also skip any key whose `algorithm` it does not support before parsing that key's `verifier_key`. In Python, with `keys` holding the JSON from `GET /v1/compliance/transparency_log/keys`:

```python
SUPPORTED = {"ecdsa_p256_sha256"}
usable = [
    k["verifier_key"]
    for k in keys["log_keys"]
    if k["algorithm"] in SUPPORTED
]
```

Only the strings in `usable` go on to the parser.